**Q: I'm new to OpenTelemetry. My Go service calls Claude through the Anthropic SDK. What is the first thing I need to do to get those calls traced?**

Register a global tracer provider, which is the OpenTelemetry object that creates spans and hands them to an exporter. Do it before the first Claude API call that you want traced. After that, an ordinary client from the Anthropic Go SDK works, with no tracing options on it:

```go
// provider is a tracer provider you built with sdktrace.NewTracerProvider
otel.SetTracerProvider(provider)

client := anthropic.NewClient()
```

Order matters here: the registration belongs ahead of the first call that should produce a span. The `otel` package is imported from `go.opentelemetry.io/otel`.